Zingage's case study, published by Anthropic, lists the problems home care agencies faced before adopting the Claude-powered platform. No-call, no-shows often went undetected until a client's family phoned to ask where the caregiver was. Overnight calls from clients went to voicemail and stayed there until morning. Every interaction, schedule change, and incident also had to be documented correctly in the electronic medical record (EMR) for audit readiness and fraud prevention, and that work fell on already-strained staff.